Every five hours for a session limit, where the plan has one, and once a week for weekly limits: this reset schedule on paid Claude plans (Pro, Max, and Ultra) holds even after a subscriber has exhausted an included limit and moved to pay-as-you-go billing. The resets happen at their normal intervals while requests are being paid for with usage credits.